A platform team may want backend engineers to get `secrets-vault`, `deploy-kit`, `db-migrate` and `oncall-runbook` in Claude Code without installing each plugin separately. Since `name` is the only thing a plugin manifest requires, the team can publish in its internal marketplace a plugin that simply lists those four as dependencies. Users then run `claude plugin install` once. A plugin used this way is a bundle, here called `backend-standard`:

```json
{
  "name": "backend-standard",
  "dependencies": [
    "secrets-vault",
    "deploy-kit",
    { "name": "db-migrate", "version": "^3.0" },
    "oncall-runbook"
  ]
}
```